**A pairing session: recovering a lost file ID with the Claude Files API in TypeScript**

**Maya:** Last week I uploaded `report.pdf` through the Claude Files API, which stores files so that Messages API requests can reference them by ID. I never saved the ID. Can I get it back?

**Tomas:** List what is stored. In the TypeScript SDK, `client.files.list()` works with no arguments, and the result is an async iterable, so `for await` hands over one file object each time through the loop.

```typescript
import Anthropic from "@anthropic-ai/sdk";

const client = new Anthropic();

for await (const f of client.files.list()) {
  if (f.filename === "report.pdf") {
    console.log(`${f.id}: ${f.filename} (${f.size_bytes} bytes)`);
  }
}
```

**Maya:** So `f.id` is what I lost?

**Tomas:** Yes. It looks like `file_011CNha8iCJcU1wXNR6q4V8w`. That string goes straight into the single-file methods: `client.files.retrieveMetadata`, `client.files.delete` and `client.files.download`.

**Maya:** Should I call `retrieveMetadata` afterwards to learn the size?

**Tomas:** Not for that. Listed items already carry `filename` and `size_bytes`, the same two fields that appear on the object `retrieveMetadata()` returns. The size is in bytes in both places.

**Maya:** Will running this loop show up on the bill?

**Tomas:** No. File operations such as uploading, listing and deleting are free. Billing applies when the file's content is used in a message, and it is counted as input tokens.

**Maya:** Is there anything to check before I run it?

**Tomas:** Confirm that `@anthropic-ai/sdk` is at 0.119.0 or later, because `client.files` with no beta header needs it. Also remember that the Files API isn't available on Amazon Bedrock or Google Vertex AI.